Maven users who want to call Claude Models on Google Cloud (Anthropic managed) from Java add two dependencies, not one:

```xml
<dependency>
    <groupId>com.anthropic</groupId>
    <artifactId>anthropic-java</artifactId>
    <version>3.27.0</version>
</dependency>
<dependency>
    <groupId>com.anthropic</groupId>
    <artifactId>anthropic-java-google-cloud</artifactId>
    <version>3.27.0</version>
</dependency>
```

A Gradle build lists those same two coordinates in `implementation(...)` lines. With both in place, Java code reaches the service through the beta SDK client for this offering, whose Java name is `GoogleCloudBackend`.